**My result builder assumes every tool result is a single piece of text. Will that hold for the browser toolset?**

It won't hold for every member tool. With Claude's browser use tool (`browser_toolset_20260801`), the `content` array of a `tool_result` can combine block types. A `navigate` result can open with a text block and follow it with a `browser_state` block, which reports the tab that loaded:

```json
"content": [
  { "type": "text", "text": "Navigated to https://example.com/docs" },
  {
    "type": "browser_state",
    "tabs": [
      {
        "tab_id": "tab-1",
        "title": "Documentation",
        "url": "https://example.com/docs",
        "active": true
      }
    ]
  }
]
```

A `read_page` result, by contrast, goes back as text listing the page's elements with their references. Have your builder accept a list of blocks so both shapes fit.